**I never set a role on my service account. What did it get?** My `anthropic_service_account` resource has no role argument at all, and I'm wondering whether a generous scope on the federation rule makes up for that.

It got `developer`. In the Anthropic Terraform provider, `organization_role` is an optional argument on `anthropic_service_account` that sets the account's role in the organization, and `developer` is the default when you omit it.

A generous scope doesn't compensate. A federation rule exchanges a workload's identity token for a Claude API access token, and that token receives only what both sides allow: the rule's `oauth_scope` and the `organization_role` of the service account that the rule targets. Widening one of the two leaves the token limited by the other, so check them as a pair when a federated job lacks access.